# How to Release and Retire a Claude Code Plugin That Others Depend On

This procedure is for an author who publishes a plugin through a Claude Code marketplace, the `marketplace.json` catalog that users add with `/plugin marketplace add`. Each plugin appears in that catalog as an entry. An entry can declare dependencies on other plugins, and those plugins may belong to a different marketplace, so the plugins relying on yours are not necessarily in your own catalog.

## Releasing a version

1. Commit the release to the plugin's git repository.
2. Name the tag after the convention `<plugin>--v<version>`: the plugin name, two hyphens, the letter `v`, then the version.
3. Push the tag.

For version 1.2.0 of a plugin named `code-formatter`:

```bash
git tag code-formatter--v1.2.0
git push origin code-formatter--v1.2.0
```

The exact form matters because a dependent plugin can state a version range, and ranges resolve against tags written this way. Tagging your releases is what lets those dependents resolve a version of your plugin.

## Retiring the plugin

Claude Code marketplaces offer no deprecated status, so there is no flag that keeps an entry listed while marking it as outdated. The closest equivalent takes up to three steps:

1. Delete the plugin's entry from `marketplace.json`.
2. In `renames`, map the plugin's name to `null`. In this example, `code-formatter` is the name that maps to `null`.
3. Optionally, set `forceRemoveDeletedPlugins`.

The first two steps make up the removal itself, and the third is your choice as the marketplace owner.